**In which order do things get appended to `messages`, and when do I stop looping? Python, one tool, thinking enabled.**

Append Claude's response whole, thinking blocks included, then check `stop_reason`. Anything other than `"tool_use"` ends the loop. Otherwise, send one user message containing a `tool_result` for every `tool_use` block and call the Claude API again. Here `SYSTEM` is your system prompt, `get_record` your tool definition and `RECORDS` a lookup dictionary:

```python
while True:
    response = client.messages.create(
        model="claude-opus-5-6",
        max_tokens=16000,
        thinking={"type": "adaptive", "display": "summarized"},
        system=SYSTEM,
        tools=[get_record],
        messages=messages,
    )
    messages.append({"role": "assistant", "content": response.content})
    if response.stop_reason != "tool_use":
        break
    results = [
        {
            "type": "tool_result",
            "tool_use_id": block.id,
            "content": RECORDS.get(str(block.input["id"]), "Not found"),
        }
        for block in response.content
        if block.type == "tool_use"
    ]
    messages.append({"role": "user", "content": results})
```

The assistant message goes in before the results so that its thinking blocks return unchanged.